**Q: A coworker told me that once Claude Code compacts, my CLAUDE.md and the plan from plan mode get squashed into the summary and I should paste them back in. True?**

No, there is nothing to paste. Compaction summarizes the conversation history to fit the context window, but these items do not depend on that summary. Claude Code reloads the project-root CLAUDE.md, unscoped rules (those without `paths:` frontmatter), auto memory, and the plan Claude wrote in plan mode from disk. The system prompt and your output style both still apply as well.

Your coworker's concern does hold for a different group: a subdirectory's CLAUDE.md and path-scoped rules can be summarized away, and they come back only on demand.